**I look after about forty Macs at our company. Do I really have to walk each person through installing Claude Desktop by hand?**

No, provided your organization is on a Team or Enterprise plan. Administrators on those two plans can deploy Claude Desktop for macOS automatically, which lets them manage both installations and updates centrally instead of machine by machine.

The route for this is a mobile device management (MDM) solution, such as Jamf, Kandji or Microsoft Intune. You upload the Claude Desktop `.pkg` installer package to the MDM solution and deploy it to the Macs you choose.